The cold-start-interview skill of `legal-builder-hub` (anthropics/claude-for-legal) tells Claude to verify legal facts a user states during setup. When an answer includes a rule citation, statute number, case name, deadline, threshold, jurisdiction or registration number that Claude can sanity-check, it does so before writing the configuration. A conflict with Claude's understanding or with pasted material is raised for confirmation and tagged `[premise flagged — verify]`. The skill's reason is that a wrong fact in CLAUDE.md propagates into every future output.